**The response said `x-should-retry: true`, so can I wrap the create call in my own loop?**

*I dumped the failed response from `client.Beta.Agents.New()` and saw that header, yet the Anthropic Go SDK made no second attempt.*

Don't loop blindly. The SDK's behavior is deliberate: for restricted create methods such as this one, it retries only after a 429 Too Many Requests response or a failure to connect. Every other error comes straight back to you, even when the response carries `x-should-retry: true`.

After a server error, or a connection that dropped or timed out once the request was sent, the API might have created the agent anyway. Repeating the call could then give you two. Check whether the resource exists first, and call the method again only if it doesn't.